While reviewing agent-written code for Canopy, Salma finds two descriptions of a project record, one as a bullet list in the spec and one as code. She wants to know which one wins.

The code does. The Canopy build plan, a spec for a JIRA-like app at `prompts/canopy/BUILD_PLAN.md` in the archived repository anthropics/riv2025-long-horizon-coding-agent-demo, says that the canonical type definitions for its core data entities are the Zod schemas in `shared/src/schemas/`. The field lists in the plan provide human-readable context. Its instruction to the coding agent reads: "When writing code, ALWAYS import types from @canopy/shared — never redefine them."

For a project, Salma checks against `shared/src/schemas/project.ts`, and she rejects any locally written copy of the type. The plan's claim is that when frontend and backend both import from `shared/`, a contract mismatch is impossible at compile time.